# Design note: sequencing disruptive cluster changes for self-hosted Claude Managed Agents

Some cluster changes are cheap before self-hosted Claude Managed Agents is installed and costly afterward. This note records how we order them on our Google Kubernetes Engine (GKE) and Azure Kubernetes Service (AKS) clusters. Sandboxes are the per-session pods that run agent tools.

**GKE: choose the release, then the cluster version.** A GKE minor version upgrade is one-way. Release 0.16.0 calls for remaining on GKE 1.35 with automatic upgrades held, so a cluster meant for that release isn't upgraded. A new install of the latest release goes the other way. We upgrade to 1.36.3-gke.1767000 or later where possible, and then enable the Agent Sandbox add-on:

```bash
gcloud beta container clusters update <cluster> --enable-agent-sandbox
```

A cluster that had the add-on enabled earlier gets checked for a required migration, whether or not it has sandboxes. Where the upgrade isn't possible yet, we hold automatic upgrades, install, and schedule the sandbox migration ahead of the hold's end date.

**AKS: disable LocalDNS at pool creation.** LocalDNS is a node-level DNS proxy, and AKS might switch it on by itself. A sandbox able to reach it won't start in the `closed` or `gateway` egress modes, which restrict sandbox network access. For those modes, it has to be off in each pool that can run sandboxes or the egress gateway. We save Microsoft's template as `localdns.json`, set the top-level `mode` to `Disabled`, and give `--localdns-config ./localdns.json` to `az aks nodepool add`.

Doing this later means passing the same option to `az aks nodepool update`, which reimages the pool's nodes. Files in `/workspace` are preserved, but running commands are stopped.